The manage-campaigns component of the Realize Plugin for Claude makes changes in Realize. Using the Realize MCP write tools, it creates and updates campaigns, native and display items, and account-level conversion rules. According to the plugin's listing on claude.com, it activates on any write-intent request, which includes asking to create something, edit it, or pause or resume it.